The Analytics page in the Claude for Government organization admin portal reports on usage across a whole organization. It shows requests, tokens, spend, active users, top users and credit balance over time, and its data can be saved as CSV files for reporting. The page is meant for organization owners who need to understand how their organization is using Claude and how quickly it is consuming credits.